A freelance developer who had set her translation app aside for a few months came back to it in July 2026 and wanted to know whether the ceiling on how much traffic she could send to Claude had shifted while she was away. It had. On June 26, 2026, Anthropic announced higher rate limits for the Claude API, meaning higher caps on how much an organization can use the API, along with a simpler set of three usage tiers: Start, Build, and Scale. A usage tier is the level an organization sits at, and limits are set per tier. The announcement appeared in the Claude changelog under the title "Higher API rate limits and three simpler usage tiers" and applies to API accounts. To see her own tier and current limits, she can look in the Claude Console.